A marketing director has just installed Anthropic's productivity plugin and has no wish to type out every coworker, campaign and abbreviation by hand. The plugin's memory-management skill describes a bootstrapping step, meaning a way to fill workplace memory for the first time. She runs one command:

```
/productivity:start
```

It initializes memory by scanning her chat, calendar, email and documents. From those it extracts people and projects, and it starts building the glossary, the file `memory/glossary.md` that records workplace shorthand, acronyms and internal language. That memory is what lets Claude decode brief requests the way a colleague would. The glossary is only started at this point, so she can add more later by saying "remember this" or "X means Y".